Ingrid runs developer tooling at a logistics firm that uses Claude Code on Amazon Bedrock. Some teams want Claude Opus 4.7 and others want Claude Opus 4.6, each through its own application inference profile. So far she has told people to rewrite an environment variable whenever they switch.

That workaround exists because the `ANTHROPIC_DEFAULT_*_MODEL` environment variables, such as `ANTHROPIC_DEFAULT_OPUS_MODEL`, configure one inference profile per model family. A single variable can't serve two Opus versions.

The `modelOverrides` setting is built for this case. Placed in the Claude Code settings file, it exposes several versions of one family in the `/model` picker and routes each to its own application inference profile ARN. Ingrid adds one entry keyed `claude-opus-4-7` and another keyed `claude-opus-4-6`, each with its ARN as the value, and developers choose between them in `/model`.